**Avoiding choppy lines in a Slack GIF**

"Choppy and amateurish" is how lines drawn with `width=1` are described in Anthropic's guidance for Slack GIFs, and the remedy is a minimum of `width=2` on every outline and line. A PIL call like this one clears that minimum:

```python
draw.line([(x1, y1), (x2, y2)], fill=(r, g, b), width=5)
```

The aim is a GIF that looks polished rather than like placeholder graphics. This guidance is part of the slack-gif-creator skill in the anthropics/skills GitHub repository.